A `post-session` hook can save unpushed work when a Claude Tag session on a self-hosted runner is deleted. If the runner still holds a session at the moment the Enterprise plan's **Retention period for Claude Tag sessions** setting deletes it, the runner stops the session. As at the end of any session, it then normally removes any local branch or working tree it set up for that session alone. Work that wasn't pushed can be lost unless the hook saves it.